# Decision Guide: Matching a Task to a Component of the Apify Plugin for Claude

The Apify plugin in the Claude marketplace works with Actors, Apify's serverless cloud programs. The questions below cover three of its skills and its agent.

**Do you want data from a website or platform?**
Look at `apify-ultimate-scraper`. The plugin's listing calls it a "Universal AI-powered web scraper for any platform." The platforms it names include Instagram, Facebook, TikTok, YouTube, LinkedIn, X/Twitter, Google Maps, Google Search, Google Trends, Reddit, Airbnb and Yelp.

**Do you have an application that needs scraping, automation or data extraction added?**
That case belongs to `apify-sdk-integration`, provided the application is written in JavaScript/TypeScript or Python. The skill integrates Apify into the existing application by means of the `apify-client` package.

**Are you writing, changing or fixing an Actor?**
Choose `apify-actor-development`. It is intended for creating a new Actor, modifying one that exists or troubleshooting one, and its scope runs across development, debugging and deployment.

**Would you rather have the request routed?**
The plugin's agent, named `apify`, handles web scraping, automation and Actor development by reading the intent of a user's request and routing it to the appropriate skill or MCP tool.

| Goal | Component |
|---|---|
| Scrape a platform such as Reddit or Yelp | `apify-ultimate-scraper` |
| Add Apify to a JavaScript/TypeScript or Python app | `apify-sdk-integration` |
| Develop, debug or deploy an Actor | `apify-actor-development` |
| Route a request by intent | `apify` agent |